Handing the agent loop to Anthropic's infrastructure, so that it no longer runs in a process you operate, is the move from the Claude Agent SDK to Claude Managed Agents (beta). The concepts carry over: an SDK developer already deals with agents, tools, and sessions. What remains is mostly translation work, in which SDK configuration objects such as Python's `ClaudeAgentOptions` are mapped to their counterparts on the API side, such as an agent created with `client.beta.agents.create(...)`.